**Fields of `agent.custom_tool_use` in the Python SDK**

Three fields of the `agent.custom_tool_use` event matter to a Claude Managed Agents client. `event.name` identifies which custom tool the agent invoked, `event.input` holds the arguments, and `event.evaluated_permission` decides whether the client runs the tool. A custom tool is one declared on the agent with `"type": "custom"` and executed on the client's side.

```python
import json

with client.beta.sessions.events.stream(session_id=session.id) as stream:
    for event in stream:
        if event.type == "agent.custom_tool_use":
            print(f"Custom tool call: {event.name}")
            print(f"Input: {json.dumps(event.input)}")
            print(event.evaluated_permission)
```